`web-fetch`, Claude Code's built-in subagent for reading web pages, is off in setups such as these: you turned the subagent off; you connect through an LLM gateway on Claude Code v2.1.330 or later; or Claude Code doesn't fetch feature flags, for example on Amazon Bedrock or with `DISABLE_TELEMETRY` set. When the subagent is off, Claude calls the WebFetch tool itself.